**Q: We've built on financial data feeds before, and rate limits are always the sore spot. What does the Finance Toolkit plugin for Claude do about them, and where does its macro data come from?**

Finance Toolkit, a plugin in the Claude marketplace, has a rate limit fallback to Yahoo Finance built in, according to its listing. A fallback here means an alternative data source the plugin turns to when a rate limit is hit. Macro data is described separately: the plugin uses macro databases from OECD and GMDB, and these are accessed independently. For context, the plugin also requires a Financial Modeling Prep API key to access 30+ years of financial data.